**Q: Don't I need the full dated model ID in an MCP sampling hint? I figured clients compare it exactly.**

No exact ID is needed. In Model Context Protocol (MCP) version 2026-07-28, a client SHOULD treat `ModelHint.name`, the model-name hint a server includes in its `ModelPreferences` for `sampling/createMessage`, as a substring of a model name. For example:

- `claude-3-5-sonnet` should match `claude-3-5-sonnet-20241022`
- `sonnet` should match `claude-3-5-sonnet-20241022`, `claude-3-sonnet-20240229` and so on
- `claude` should match any Claude model

A longer string narrows the candidates, and a shorter one widens them. Matching is not limited to substrings, since the client MAY also map the hint to another provider's model or model family in a similar niche. `ModelHint` is deprecated as of protocol version 2026-07-28 (SEP-2577) and remains in the specification for at least twelve months.